On a whiteboard at a freight brokerage, a developer has drawn a single box labeled "invoice bot" and crammed three kinds of notes into it: what the bot knows, what machine it works on, and what happened last Tuesday. Claude Managed Agents gives each kind its own object.

The **agent config** holds the tools, skills, model and system prompt. It is reusable and versioned, so the invoice-checking behavior is defined once.

The **environment config** describes the sandbox where the agent's tools execute. It is reusable across agents, so a later claims-sorting agent could run on the same one.

The **session** is a single run. Tuesday's batch was one session and Wednesday's is another.

The developer supplies the two configs, then starts each run with `sessions.create()`. Anthropic hosts the product and runs the agent loop.